**Q: Deadline vs. finish time: is there any real difference in how I measure latency for Claude workloads?**

Yes, each has its own usual measure. A machine caller with a deadline, such as a program that needs its Claude API response within a set time, is judged on the whole call at a high percentile, compared against that deadline. A job with a finish time is judged on the wall-clock time of the entire job, measured at the concurrency that production uses. For the deadline case, be careful how high a percentile you choose, because p99 (the slowest 1 in 100 requests) needs many tasks to measure reliably, and a few dozen tasks give only a hint.